**Q: Can I just tell Claude Fable 5.2 to ignore mismatched thinking blocks instead of returning a 400, and leave it that way?**

You can turn it on, but treat it as temporary. The setting `thinking.block_binding.prefix_mismatch_behavior` controls what happens when a prefix check fails, meaning you edited `system`, `tools`, or earlier messages and sent thinking blocks back. Setting it to `"drop_block"` drops the affected blocks and continues without that reasoning. It requires `thinking-binding-controls-2026-08-01` in the `anthropic-beta` header.

Dropping blocks can raise output tokens, so use `"drop_block"` as a stopgap while you fix the edit. The default is `"error"`, and that is the value to keep in production on Claude Fable 5.2 if a mismatch can only mean a bug in your code.